A product manager has twenty candidate features and weighs each on several variables. Ranking by any one column of her sheet gives an order she doesn't trust. A colleague showed her a chart that Claude drew for choosing research grants, and she assumed it applied only to funding.

The approach carries over. Asking Claude in chat on Claude.ai for a tradeoff chart works on any decision that involves holding several variables and doesn't sort cleanly by one column, and roadmap priority and staffing are both examples. She describes the tradeoffs she is trying to hold at once and names the tension directly, in the way a grant seeker writes "long shots for big money versus safer bets." The chart then appears as part of Claude's answer, with every dimension visible together.